A client engagement has ended, and a freelance developer designing an admin screen wonders how to let someone retire a project without wiping it by accident. The Canopy build plan handles this with a "danger zone" in project settings. Canopy is a JIRA-like project management app specified in `prompts/canopy/BUILD_PLAN.md`, part of Anthropic's archived repository anthropics/riv2025-long-horizon-coding-agent-demo.

The danger zone holds three actions. Archiving a project is reversible. Deleting a project is irreversible and requires confirmation. Exporting project data produces JSON. For the finished engagement, archiving is the choice that can be undone later, and a user who does intend to delete can run the JSON export first to keep a copy of the project's data.